**A figure for the board, with proof attached**

Tobias manages facilities for a regional chain of gyms. His director wants two pages on energy costs by Thursday, and last quarter she rejected his summary because she couldn't tell where any of the numbers had come from. He needs something brief in which every statistic can be traced.

Research Report Writer, a plugin listed in the Claude marketplace on claude.com, is aimed at this kind of request. Its listing describes the exchange this way: "Ask a question and get a short report with the source beside each figure." That placement suits Tobias, because a reader checking a number finds its origin right next to it.

To try it, he opens the plugin's page at claude.com/marketplace/plugins/research-report-writer, selects Add to Claude, and then puts his question about energy costs to Claude.